A developer on a hotel-booking chatbot is writing a handler that posts to the team's chat channel when the company's own encryption key is refused. He planned to put the affected workspace's name in the message, but the payload has no such field.

Encryption key events from organization webhooks (beta, Claude API) identify the customer-managed key alone:

```json
{
  "type": "event",
  "id": "whe_8c1d5e2a9f4b7036d1e8a5c2f9b40d73",
  "created_at": "2026-11-20T09:14:07.482913Z",
  "data": {
    "type": "external_key.failed",
    "id": "ekey_011CZkZFr7KpXc4nMgSvQh3w",
    "organization_id": "org_011CZkZBj9RsYd3wNcHvKq6t"
  }
}
```

The top-level `id`, starting with `whe_`, belongs to the event. `data.id`, starting with `ekey_`, is the key's ID. `data.type` gives the event type, and `data.organization_id` gives the organization. No workspace appears, since several workspaces can share one key. His handler can find them by listing workspaces with `include_default=true` and matching `external_key_id` against `data.id`.